**Proxy key details or network events missing from an export**

An administrator looking for Agent Proxy key details, or for network events (Anthropic's best-effort records of Claude Tag requests through the proxy), may not find them in exported organization data. That holds even for an organization that ran the self-hosted Agent Proxy in the past and has since moved to customer-managed encryption keys, or CMEK. The organization data export can leave both kinds of record out.